**The `source` parameter of List Skills (Claude API)**

`source` is an optional string query parameter of the Claude API's List Skills endpoint, `GET /v1/skills`, and it filters skills by origin. When it is provided, only skills from the specified origin are returned. The value `"custom"` limits the results to user-created skills, and `"anthropic"` limits them to Anthropic-created skills.

```bash
curl "https://api.anthropic.com/v1/skills?source=custom" \
    -H 'anthropic-version: 2026-10-21' \
    -H "Authorization: Bearer $ANTHROPIC_API_KEY"
```